# Worked example: reading Claude Code metric data points

An analyst pulls three data points from a collector that receives Claude Code's OpenTelemetry metrics. `OTEL_LOG_TOOL_DETAILS` is not set to `1`, so some names are replaced with placeholders. Only selected attributes are shown.

```text
A  claude_code.cost.usage           query_source="subagent"  agent.name="custom"  effort="high"
B  claude_code.cost.usage           query_source="main"      speed="fast"
C  claude_code.lines_of_code.count  type="removed"           model="claude-sonnet-5"
```

**Point A** came from a subagent. `agent.name` gives the subagent type, and `"custom"` indicates a user-defined one, because built-in agents and agents from official-marketplace plugins appear verbatim. The request ran at `"high"` effort, one of the levels `"low"`, `"medium"`, `"high"`, `"xhigh"`, and `"max"`. No `skill.name` is present, so no skill was active. A skill becomes active through the Skill tool or a `/` command, and a spawned subagent inherits it. Built-in, bundled, user-defined, and official-marketplace plugin skill names appear verbatim, while third-party plugin skills can read `"third-party"`.

**Point B** used fast mode, the only case in which `speed` is set. It has no `agent.name` because no named subagent type issued it. It has no `effort` because Claude Code sent no effort level, as happens on a model that doesn't support effort. Besides `"main"` and `"subagent"`, `query_source` can be `"auxiliary"`, `"plugin_model_complete"`, or `"plugin_model_classify"`. The last two cover a mod's `$.model.complete` and `$.model.classify` requests, counted from v2.1.324.

**Point C** counts removed lines, and the other `type` value is `"added"`. Its `model` attribute names the model that made the change. The cost counter has a `model` attribute too, so cost and changed lines can both be grouped by model.